Sending a question to her Claude Code bot from her phone, freelance editor Inés cannot tell whether the message arrived until a full reply shows up. She would like a quick visible sign.

The Discord plugin offers `ackReaction` in `~/.claude/channels/discord/access.json`. It names the reaction that the bot adds to an inbound message on receipt, working as a "seen" acknowledgment:

```jsonc
"ackReaction": "👀"
```

Inés can change it with a command such as `/discord:access set ackReaction 🔨`. Unicode emoji work directly, while a custom server emoji needs the full `<:name:id>` form. Should the reactions start to feel like clutter, an empty string turns them off:

```
/discord:access set ackReaction ""
```